Someone who wants crypto research and market data inside Claude may need to search governance documents, news and research, or to run queries against asset, protocol and market datasets. The same person may also want to read their watchlists, or to follow industry developments through Blockworks' monitoring coverage. All of these tasks are covered by one listing in the Claude plugin marketplace, the plugin named Blockworks, whose research and data come from Blockworks itself.